**Q: My understanding is that Claude's Slack connector can look up more than chat messages, such as files and people. Have I got that right?**

That's correct. According to its listing in the Claude marketplace, the Slack connector can search and retrieve five kinds of Slack content: messages, channels, threads, files, and users. The listing says that this retrieval serves the purpose of "giving Claude the context to streamline your work." A person who has added the connector can therefore have Claude find a thread, a channel, a file, or a colleague in Slack and work from what it finds.